The FreshTrak mobile app is Mid-Ohio Food Collective's app for the people it serves, whom the food bank calls neighbors. Anthropic's case study described it as launching "this fall." With the app, someone can find open pantries nearby, create a profile once, reserve a visit at participating pantries, and arrive with check-in already done. The Food Collective's team used Claude to build the app's neighbor-facing flows and the APIs that feed it.